**How the Claude Cookbooks latency notebook estimates the first visible token**

The latency optimization notebook in the Claude Cookbooks estimates a task's first visible token for the attempts in `sweep.jsonl` and `baseline.jsonl`. An estimate is needed because a model call that thinks before it writes produces a thinking token first, and nothing readable reaches the client at that moment. The notebook adds the first call's thinking, taken at that call's own rate of output, to arrive at the estimate.